Copying long IDs by hand from one notebook into another is how a data engineer currently shares his analyst agent between projects, and he has already mistyped one.

The Claude Cookbook data analyst example for Claude Managed Agents stores them in a `.env` file instead, using `set_key` from python-dotenv. It saves the environment ID (the container template), the agent ID (model, prompt and tools) and the agent version as a string:

```python
from dotenv import set_key

set_key(".env", "ANALYST_ENV_ID", env.id)
set_key(".env", "ANALYST_AGENT_ID", agent.id)
set_key(".env", "ANALYST_AGENT_VERSION", str(agent.version))
```

Another Python notebook, such as the cookbook's `slack_data_bot.ipynb`, can then start new sessions with those values, since agents and environments are created once and reused. Before running these lines, he must confirm that `.env` is listed in `.gitignore`, and he must never commit the file.